# Credentials and Remote Control in Claude Code

Remote Control, which lets claude.ai/code and the Claude mobile app drive a Claude Code session on your machine, works only with a claude.ai subscription login on a Pro, Max, Ultra, Team, or Enterprise plan. Three credential situations prevent it from starting.

The first is having no login at all. When you are signed out, `/remote-control` answers with `Remote Control requires a claude.ai subscription.` or `/remote-control requires a claude.ai subscription.`, while `claude remote-control` prints `You must be logged in to use Remote Control. Remote Control is only available with claude.ai subscriptions.` Running `claude auth login` in your shell is the remedy.

The second is a login that another credential overrides. The message then starts with `Remote Control requires claude.ai subscription auth.` and identifies the credential in use, as in `ANTHROPIC_API_KEY is set, so this session is using API-key auth`. `ANTHROPIC_AUTH_TOKEN` and an `apiKeyHelper` setting are reported in the same manner. Besides running `claude auth login`, you must take out the named credential and restart Claude Code. The two variables can live in your shell environment or in a settings file's `env` block; `apiKeyHelper` is removed by deleting that setting.

The third is a long-lived token, from `claude setup-token` or the `CLAUDE_CODE_OAUTH_TOKEN` environment variable. Such tokens are unable to establish Remote Control sessions, and Claude Code reports "Remote Control requires a full-scope login token". To resolve it, clear `CLAUDE_CODE_OAUTH_TOKEN` from your shell environment or the `env` block of your settings file, run `claude auth login`, and then restart Claude Code.